**Moving an EFS workspace to a new bucket via the Admin API. Detach the old one, then attach the new one?**

Skip the detach. If you remove the old bucket first, new Sealed Safety Data can go to Anthropic-managed storage.

For customer-owned storage in Enterprise Frontier Safeguards (EFS, in beta), start by registering the new bucket and activating it. Then send the attach request, `POST /v1/organizations/workspaces/{workspace_id}`, with `inference_data_privacy.safeguards_storage` set to type `external` and the new bucket's ID.

Check `transcripts_storage` as well, the field that the Claude Console labels **Safety Case and Transcript storage**. If it names the old bucket, change it to the new bucket's ID within that same request.